**`tool_use` and `tool_result` blocks**

A `tool_use` block is the content block in which the model calls a client tool, a tool that you run yourself, in the Claude API. It carries an `id`, the tool's `name` and the `input`:

```json
{"type": "tool_use", "id": "toolu_01D7FLrfh4GYq7yT1ULFeyMV", "name": "get_stock_price", "input": {"ticker": "^GSPC"}}
```

A `tool_result` block returns the tool's output in a subsequent `user` message. Its `tool_use_id` repeats the `id` of the call that it answers:

```json
{"type": "tool_result", "tool_use_id": "toolu_01D7FLrfh4GYq7yT1ULFeyMV", "content": "259.75 USD"}
```